A developer for a live cooking-class site needs one button that posts either to the whole class or to a single chosen person, ignores blank messages, and keeps the typed text if sending fails.

The `sendMessage` function in the React `Chat` example of the partner-built Zoom plugin (anthropics/knowledge-work-plugins repository) covers this for the Zoom Video SDK for Web. It returns early when the trimmed input is empty or when the privilege is `ChatPrivilege.NoOne`, the setting under which chat cannot be sent. Otherwise it calls `chatClient.send` when a receiver is selected and `chatClient.sendToAll` when none is.

```typescript
const sendMessage = async () => {
  if (!inputValue.trim()) return;
  if (privilege === ChatPrivilege.NoOne) return;

  try {
    if (selectedReceiver) {
      await chatClient.send(inputValue, selectedReceiver);
    } else {
      await chatClient.sendToAll(inputValue);
    }
    setInputValue('');
  } catch (error) {
    console.error('Send failed:', error);
  }
};
```

The input is cleared only after a successful send, since a thrown error skips `setInputValue('')`.